**Downloading a document the assistant wrote in a chat**

Fetching the content of a versioned document that the assistant created or revised requires its version ID, not its artifact ID. In the Claude Compliance API, a `version_id` such as `claude_artifact_version_abc123` goes into the download path:

```
GET /v1/compliance/apps/artifacts/claude_artifact_version_abc123/content
```

That value comes from the Get chat messages response, where it appears beside `id`, `title` and the MIME-like `artifact_type` (for example `application/vnd.ant.code`) in the message's `artifacts` list.